While tidying an upload script inherited from a former teammate, Aisha noticed a beta header on every plugin request. She wondered whether removing it would break the weekly release.

The header is `anthropic-beta: ce-plugins-2026-09-01`. On Create Plugin Version in the Claude Enterprise Plugins API it is accepted but optional, so the script can keep it or drop it. Dropping it comes with one condition: a request that lacks this beta header must send `anthropic-version`.

```bash
curl https://api.anthropic.com/v1/organizations/plugins/$PLUGIN_ID/versions \
    -H 'Content-Type: multipart/form-data' \
    -H 'anthropic-version: 2026-10-21' \
    -H "Authorization: Bearer $ANTHROPIC_API_KEY" \
    -F 'files[]=@/path/to/file'
```

This request omits the beta header and is valid because it includes `anthropic-version`. Aisha checks that her script sends that header before she removes the other one.